**Reusing a very long system prompt**

When a system prompt holds something as big as a novel, storing it lets later Claude API calls read it from the cache instead of processing it again. In the Claude Cookbook tutorial of August 14, 2024, written with the Anthropic Python SDK and `claude-sonnet-4-5`, the prompt text (`system_message`) went into a dictionary with `type`, `text` and an ephemeral caching marker, wrapped in a list. That list is passed as the `system` argument of `client.messages.create`, and the marker is prompt caching's `cache_control` field:

```python
system=[{"type": "text", "text": system_message, "cache_control": {"type": "ephemeral"}}]
```